Leftover `[bracket]` placeholder text, an unfilled part of the template, a citation missing from the footnotes, or a footnote number such as ¹ with no matching Notes entry would each leave a pitch deck incomplete. Catching those four gaps before delivery is the job of the Content Mapping checks. They belong to the Final Quality Checklist of the pitch-deck skill, which fills investment banking PowerPoint templates and is part of the Pitch Agent plugin in Anthropic's anthropics/financial-services repository.